**Q: Caching is on, every ticket-classification call writes to the cache, and not one ever reads from it. The instructions never change; only the ticket does. What's broken?**

Most likely your `cache_control` breakpoint is at the very end of the prompt, after the ticket. Claude API prompt caching keys an entry on the exact bytes up to the breakpoint, so including the ticket gives each request its own distinct entry that no later request matches.

Move the breakpoint to where the shared part ends, whether that's instructions, few-shot examples or retrieved docs, and leave the changing part unmarked:

```json
"messages": [{"role": "user", "content": [
  {"type": "text", "text": "<shared context>", "cache_control": {"type": "ephemeral"}},
  {"type": "text", "text": "<varying question>"}
]}]
```